**Q: My plan with the Zoom Video SDK for Linux is to join the session first and attach my custom mic and video source once I'm in. That order is fine, isn't it?**

The order needs to be reversed. According to the Zoom plugin's Video SDK for Linux guide, virtual devices (your own classes that feed custom audio or video into a session) are set on the session context before `joinSession` is called. Assign `virtualAudioMic` with audio connected and unmuted, assign `externalVideoSource`, and only then join:

```cpp
session_context.virtualAudioMic = new VirtualMic();
session_context.audioOption.connect = true;
session_context.audioOption.mute = false;

session_context.externalVideoSource = new VirtualVideo();

video_sdk_obj->joinSession(session_context);
```

`VirtualMic` implements `IZoomVideoSDKVirtualAudioMic`, and `VirtualVideo` implements `IZoomVideoSDKVideoSource`.